`client.beta.organization.spend_limits.effective.list` is the Python SDK method, in the beta namespace, that lists each Claude Enterprise member's effective monthly spend limit and period-to-date spend through the Spend Limits API. The client reads the Admin API key from `ANTHROPIC_API_KEY`.

```python
client = anthropic.Anthropic()

effective_limits = client.beta.organization.spend_limits.effective.list(limit=20)

for effective_limit in effective_limits:
    scope = effective_limit.scope
    if scope.type == "user":
        amount = effective_limit.amount or "unlimited"
        print(f"{scope.user_id}: {effective_limit.period_to_date_spend} of {amount}")
```

The loop checks `scope.type` before reading `scope.user_id`, and it prints "unlimited" when `amount` is null.